**With the docx skill, redlining is just a suggestion Claude can skip for a small edit to a legal contract, isn't it?**

Not for a legal document. The docx skill, shown in Anthropic's guide "How to create Skills" (November 19, 2025), has a workflow decision tree that makes its "Redlining workflow," a review process built on tracked changes, required for legal, academic, business, or government documents. For someone else's document it is the recommended default. "Basic OOXML editing" is meant for one's own document with simple changes. The tree also covers the cases that don't involve editing: Claude is told to use text extraction or raw XML access for reading and analyzing content, and the "Creating a new Word document" workflow for new documents.